Before sending Claude traces to an observability platform, an engineer may wonder whether additional configuration is needed for the spans to be recognized. The answer hinges on one thing the platform may or may not support. If it supports the OpenTelemetry GenAI semantic conventions, it can recognize the spans with no extra setup, since the Anthropic SDK and the Claude API both take span attributes from those conventions.